A mechanical engineer has one working model of a bracket and a set of targets it should meet. She would like to weigh several alternatives before committing, but building each by hand takes too long. Claude for Manufacturing, Anthropic's plugin for manufacturers, addresses this through its connector to Autodesk Fusion, which links Claude to that design software. The process has three steps. Claude generates variations from the engineer's existing model, scores them against the engineer's targets, and drafts a decision memo. Since Claude produces the variations, the engineer can compare more design options before choosing one. The targets are hers, and the memo is a draft, in keeping with the plugin's design of skills that end with a user's review.